**"90% of what we do"**

Search, retrieval and comprehension make up "90% of what we do," and this work is "where so much of our workforce gets burned out and it's where most care gaps accumulate." The speaker also held that AI augmentation is needed if the workforce is realistically to deliver the access to healthcare that people want and deserve. These are the views of Dr. Peter McCaffrey, Chief Digital and AI Officer at the University of Texas Medical Branch, quoted in Anthropic's case study on Qualified Health.